**Q: How soon do plugin updates reach people in Claude Desktop on 3P? A colleague opened a new session and our new skill wasn't in the `/` list.**

A pinned marketplace, fixed to one version by a commit SHA in `ref` or by `manifestSha256`, syncs when the device receives the new pin. An unpinned one syncs at launch, roughly every 10 minutes, and when a user opens a new session, **Plugins**, or **Settings**.

Unpinned marketplaces whose `credentialKind` is `"userGit"` or `"credentialHelper"` have an extra limit. When a user opens or returns to a new session, or opens Plugins or Settings, Claude Desktop checks at most once every five minutes. A new skill can therefore be absent from the `/` list until the user sends the first message.